A rewards bot at a customer-support outsourcer automatically trims the Claude cap of anyone who appears to have spent nothing. Its developer plans to trigger the cut from one reading of each agent's spending figure.

That design leans too hard on the number. In the Spend Limits API for Claude Enterprise organizations, `period_to_date_spend` is the member's spend accrued since the start of the current `period`, the recurring window over which a limit is enforced. It is a string in minor currency units (cents for USD) and might include a fraction, such as `"41280.125"`. It might also read as `"0"` while the spend reading is temporarily unavailable, so a heavy user can look idle. The field should be treated as informational, not transactional. Showing it on a dashboard from `GET /v1/organizations/spend_limits/effective` is a good use, while cutting a cap on a single `"0"` is not.